**I removed Sites.Read.All, so Claude should be locked out of SharePoint now. Correct? And will email break?**

Revoking `Sites.Read.All` alone isn't enough, because `Files.Read.All` also covers files stored in SharePoint. To block Claude's Microsoft 365 connector from OneDrive and SharePoint files on work or school accounts, revoke these in the Microsoft Entra Admin Center:

- `Files.Read`
- `Files.Read.All`
- `Files.ReadWrite.All`
- `Sites.Read.All`
- any other Files or Sites permission in your grant

That blocks file search, folder search, file reads and the file write tools. Email keeps working after this revoke, and email attachments stay readable with `Mail.Read`.